**Anthropic Human Review and your own bucket**

Anthropic Human Review has to be off when a workspace uses customer-owned storage, meaning your own bucket, for Enterprise Frontier Safeguards (EFS) on Claude Platform on AWS. As a result, reviewing Safety Cases falls to people at your organization. EFS is in beta, and those reviewers are among the people to identify while planning the setup.